# Escalation template: reporting an empty EFS status to the account team

Fill in this form before asking the Anthropic account team why a customer's Enterprise Frontier Safeguards (EFS) status is empty. It applies to platforms on Claude Platform that mark their own customers as eligible. The status is the `programs.efs` field of the customer's user profile (`Programs.Efs` in C# and Go). The account team is the last of four diagnostic steps, and the form confirms that the earlier ones were done.

**Tooling.** Are you on the latest version of the client SDK or the `ant` CLI? Update first if not, because the eligibility list and marking samples depend on it.

**Step 1, status re-read.** Did you retrieve the individual user profile with no beta whose name starts with `user-profiles-`? Some of those betas drop `programs` from the response. Record the value you saw.

**Step 2, mark lookup.** Did you retrieve the profile again with the `platform-efs-attestation-2026-11-05` beta? Record the contents of `policy_attestations`, which is spelled `policyAttestations` in Java and PHP and `PolicyAttestations` in C# and Go. A result obtained without that beta doesn't qualify: the field might be empty, and the response can't confirm a mark.

**Step 3, marking.** If no mark exists and you found the customer eligible, mark them and hold the report. State whether the profile represents one customer, because a user profile for your whole application must not be marked.

**Step 4, escalation.** Send the form only if the customer is marked and `programs.efs` is still `null`.

A customer who applies to Anthropic directly has no mark. For them, complete step 1 only, then ask the customer about their application.